Site-level permissions in Claude in Chrome let Claude work on a trusted website without repeated approvals. Claude asks for permission before visiting new sites, and a user can grant a site-level permission for a website they trust. The grant applies to those specific domains. Someone who logs calls regularly could, for example, grant it for Google Calendar and Salesforce. Claude in Chrome is available to all paid plan users.